Seven steps make up the removal of one install (a cluster's or host's tunnel stack) from a Claude Enterprise MCP tunnel:

1. Record which installs share the certificate authority (CA).
2. Move the CA if added hosts stay.
3. Test a remaining install.
4. Stop the departing install.
5. Revoke its tokens.
6. Revoke its CA if nothing else uses it.
7. Delete its credentials.

When another install shares the connect token, replace that token there after step 7.